**`thread` outside ordinary Messages requests: batches and token counts**

The `thread` field belongs to the message threads beta (header `message-threads-2026-08-12`) on Claude's `POST /v1/messages`, where it lets the server hold a conversation so each later request sends only what is new. Two neighboring features don't work with it: Message Batches and token counting. There is a substitute for the second. Count the full conversation from the application's own copy, together with `system` and `tools`.